An internal Claude-powered tool sorts photographs of factory offcuts by material. Its maintainer wants improvement rounds to proceed over lunch without waiting on him, though last month he insisted on seeing every edit to a different project before it ran.

The eval hill-climbing loop for Claude apps (`/claude-api hillclimb`) supports both habits, and the choice is made when the plan is approved. By default, each round's change is applied and the user reviews the result afterward. The alternative shows each round's diff and waits for a yes or no before that round runs. The choice is recorded as `approve_each_round` in the state file `_state.json`. For the offcut sorter he takes the default:

```json
{ "approve_each_round": false }
```

The diff-first mode is recommended for customer-facing copy, for legal, medical or regulated content, and for anything a human must own.